A run that the Claude Code Migration Kit calls Run 1 left out the per-file review pass altogether, and the very class of failure that review catches made it through to the compiler, according to the kit's RUN-NOTES on Run 1 deviations. The kit cites that result alongside a rule that doubles each module slice's cost: every fix gets an adversarial review. As in Step 3, contexts stay separate and each finding must cite either a rule or a source line. The requirement appears in Anthropic's survey build prompt, `prompts/05-survey-build.md`.